One blocked session should not stall a whole Compliance API export of local sessions, which are sessions run on users' machines. If a retention or data-handling setting for a session cannot be evaluated yet, the exporter passes over that ID, processes the remaining sessions, and comes back on a subsequent run with a fresh messages request that omits `page`. The retrieve and messages endpoints flag this case with a 503 `overloaded_error` stating that retention overrides cannot currently be evaluated `for this session`.